**Q: People keep telling me to "constrain the output format" to save money on the Claude API. Has anyone measured how much that saves?**

The Claude Cookbook cost optimization demo from August 2026 measured it on an auto-insurance claim, using the notebook's default Opus model. Two calls shared `max_tokens=4096` and the same system prompt, and only the user request changed.

The open-ended request asked for a detailed adjudication memo covering coverage analysis, liability, damages, fraud review and a final recommendation. It generated 4,096 output tokens and cost $0.1585.

The shaped request asked for exactly one line with a decision, an amount and a short reason, and included a sample line. It generated 61 output tokens and cost $0.0580, which was 63% cheaper. Input size barely differed, at 11,218 tokens versus 11,294.